**Small frictions in a long editor chat**

Elena, a front-end developer, uses Claude Code in VS Code all day. She scrolls endlessly to find an earlier answer, keeps follow-up ideas on sticky notes, and has sessions whose titles no longer match their topic.

Claude Code 2.1.339 (December 7, 2026) added several features to the new look of the VS Code extension:

- **Find in the chat** opens with Ctrl+F (Cmd+F on macOS).
- **Suggested tasks** let Claude suggest a follow-up, and one click starts it in a new session.
- **Session renaming** lets Claude rename its session when asked or when the topic has clearly changed.
- **Forms** let her answer MCP servers, the tool servers connected to Claude Code, that ask for her input.

All four were added to the new look, so Elena uses that look to get them.